# Questions gateway operators ask about Claude apps gateway

Claude apps gateway is Anthropic's self-hosted service that sits between Claude Code clients and a model provider. These answers are for teams with experience running gateways.

**We already run an LLM gateway. Do we have to replace it?**
No. If your LLM gateway or API gateway meets your needs, keep using it and configure Claude Code against it. Anthropic documents what Claude Code expects from any gateway: the endpoints it calls, the headers and body fields to forward, and what breaks when those are stripped.

**Which providers can Claude apps gateway forward to?**
An upstream, the provider that serves inference, can be the Anthropic API, Microsoft Foundry, Amazon Bedrock, Claude Platform on AWS, Google Cloud's Agent Platform, or Claude Models on Google Cloud (Anthropic managed).

**How do we see which endpoints it exposes?**
Ask a running instance. It serves a protocol reference at `GET /protocol` that covers SSO sign-in, inference, managed settings delivery, model discovery, and telemetry:

```bash
curl https://claude-gateway.internal.example.com/protocol
```

**Is that protocol frozen?**
It is not. You get advance announcement of breaking changes, without a guarantee of indefinite backwards compatibility.

**Can a gateway confirm that the caller is really Claude Code?**
It cannot. Claude Code has no client ID or secret of its own when it signs in, so a gateway cannot verify the program. The sign-in token names the developer who approved the sign-in. Fields such as `User-Agent` can be set by any client, which makes them useful for routing or metrics but not as proof of origin.